The batch worker, the component that processes requests in Claude's Message Batches API, runs the same server-side agentic loop that the synchronous Messages API uses. As a result, every server tool is usable in a batch request: web search, web fetch, code execution, MCP connectors, advisor and tool search. Moving a request that uses these tools into a batch keeps the same loop behind it.